Files that go missing from `/workspace` while a Docker Compose deployment of self-hosted Claude Managed Agents is rolled back to 0.16.x or earlier can reappear. Those releases leave session volumes unmounted, but the volumes stay on disk. Provided that a session wasn't archived, deleted, or lost in a restore, its files return in their pre-rollback state. The action that brings them back is upgrading the deployment again.